Claude Platform on AWS is the alternative to the Claude API as the place to create user profiles for Amazon Bedrock and for Claude Models on Google Cloud (Google managed). An organization there takes the role that a Claude API organization normally plays. The cost is visibility: user profiles on Claude Platform on AWS don't always report restrictions or bans.